**Installed. Now what?**

*Clicked Install on the Claude Code extension. Next step?*

Open Claude Code and sign in. That's what follows installation in both VS Code and Cursor.

In VS Code, have a project open, open any file, and click the Claude icon, an orange starburst at the editor's top right, to bring up the chat panel. If a sign-in screen appears, choose **Claude.ai subscription** for a Claude plan that includes Claude Code, or **Anthropic Console** if you pay for API usage, then finish in your browser. The extension carries its own copy of Claude Code for the chat panel, so signing in is all that remains.